**On Kubernetes, is there a way to roll our Claude Enterprise MCP tunnel onto the CA that setup added without restarting it on a mismatched cert?**

Yes. On Helm, with OpenSSL 3, these commands pull the stored certificate authority (CA) out of the Secret, verify the stored server certificate against it, and restart only if verification passes:

```bash
kubectl -n mcp-tunnel get secret mcp-tunnel -o jsonpath='{.data.ca\.crt}' | base64 -d > ca.crt
kubectl -n mcp-tunnel get secret mcp-tunnel -o jsonpath='{.data.tls\.crt}' | base64 -d |
  openssl verify -no-CApath -no-CAstore -CAfile ca.crt &&
  kubectl -n mcp-tunnel rollout restart deployment/mcp-tunnel &&
  kubectl -n mcp-tunnel rollout status deployment/mcp-tunnel
```

Be aware that the first line overwrites any `ca.crt` in the current directory. If your install has another name, use it in place of `mcp-tunnel`. Without an `OK` from the check, revoke nothing. Research preview tunnels need release 3.0.0 or later.